**The `spawn-runner` hook and creator identity**

The `spawn-runner` hook in Claude Code self-hosted environments runs on the orchestrator, at a point when a session is queued and no runner exists for it yet. It receives the session creator's identity in plain environment variables such as `CLAUDE_RUNNER_ACCOUNT_EMAIL` and `CLAUDE_RUNNER_ACCOUNT_ID`. This surface never verifies the session token, the signed JWT that sessions carry in `CLAUDE_CODE_SESSION_ACCESS_TOKEN`. Self-hosted environments are in public beta on Team and Enterprise plans.